**Editing text and filename together: one request or two?**

*Hey all! A memory at `/drafts/release.md` in our Claude Managed Agents store is final now. I'd like to polish the wording and put it under `/final/`. Do I need separate calls?*

One call does both. `client.beta.memory_stores.memories.update` can change a memory's `content`, its `path`, or the two together. With the Python SDK:

```python
client.beta.memory_stores.memories.update(
    mem.id,
    memory_store_id=store.id,
    path="/final/release.md",
    content="Releases ship on Tuesdays after review.",
)
```

Here `mem.id` is the memory's `mem_...` ID. Leave out `content` and pass only the new `path`, and the call is a plain rename. Watch the destination: if `/final/release.md` is already occupied, the rename fails with `409 memory_path_conflict_error`. Memory stores are in public beta, and the SDK adds the `agent-memory-2026-07-22` header automatically.